Viewing the spaces, lists and columns of GoHighLevel Project Management from a Claude chat, creating project tasks, shifting them into a different column or list, assigning them and leaving comments are all possible once approval is given. These boards are reachable on the condition that the user's location has Project Management switched on. The skill behind this work is project-boards, included in the Task Manager for GoHighLevel plugin.